# Five ledgers compared in the month-end-prep skill

The month-end-prep skill, part of Anthropic's Small Business plugin in the GitHub repository anthropics/knowledge-work-plugins, treats accounting ledgers as peers. MYOB, NetSuite, QuickBooks, Xero and Zoho Books are all eligible, and whichever one is connected runs the month-end close. The close sequence stays the same, and so does the close packet, the document that gets forwarded to accountants and lenders.

What differs is the data each ledger supplies. In the table, P&L means profit and loss, and AR and AP mean accounts receivable and accounts payable.

| Ledger | What it supplies | Gaps and notes |
|---|---|---|
| MYOB | P&L, AR and AP balances, sales totals | No bank balances; the bank side comes from a statement upload |
| NetSuite | P&L and register, via reports and SuiteQL | Described by the skill as common at the larger end of the segment |
| QuickBooks | P&L and transaction list | Mapped in quickbooks-reconcile.md |
| Xero | P&L, bills, invoices, bank-transaction queue | Mapped in xero-reconcile.md |
| Zoho Books | Invoices, expenses, purchase orders, customer payments, bank and cash balances with an uncategorised count per account | No bill object, no bank-transaction feed, no report endpoints; mapped in zoho-books-reconcile.md |

MYOB and Zoho Books both lean on files from outside the connection. A business on MYOB gets its P&L from the ledger but needs an uploaded statement for the bank side. A business on Zoho Books is nearly the reverse on balances, since bank and cash balances are supplied, but both its P&L and its bank statement arrive as exports. Zoho Books is the only one of the five that does not deliver the P&L directly.